A finance administrator at a marketing agency is reviewing automated agent jobs and sees `"amount": "2500"` next to `"currency": "USD"` in an export. She flags it, believing that someone allowed one job to spend two and a half thousand dollars.

The figure is in cents. In Claude Managed Agents (beta), a deployment, meaning a configured instance of an agent, has a `budget` field of this form:

```json
{
  "budget": {
    "type": "limit",
    "max_list_cost": {
      "amount": "2500",
      "currency": "USD"
    }
  }
}
```

The budget's `type` is `limit`, and `max_list_cost` holds the amount and currency. Because `amount` is a string counted in cents, `"2500"` means $25 and `"500"` means $5. Any script that fills her spreadsheet should parse the string and divide by 100 to show dollars.